Grace runs an outbound proxy that strips any request header not on an approved list. Before letting an admin script look up the workspaces for a federation rule, she needs to know which Anthropic-specific headers that call can carry.

The script calls the Claude API's beta List Federation Rule Workspaces endpoint, `GET /v1/organizations/federation_rules/{federation_rule_id}/workspaces`, which accepts two optional headers. `anthropic-version` is a string, sent for example as `anthropic-version: 2026-10-21`. `anthropic-beta` is an array of `AnthropicBeta` values. A request may include either, both or neither.

Grace adds both names to the list. She also lets the `Authorization` header through, because the endpoint requires an OAuth access token with the `org:admin` scope, which the script sends as a bearer token. An Admin API key is not accepted.